**Worked example: checking a Claude apps gateway policy before release**

An operator has edited the managed policies in a Claude apps gateway's `gateway.yaml`, adding a hook and a `managedMcpServers` entry, which provides an MCP server to matching Claude Code clients. The entry contains a `${VAR}` reference.

**The CI job.** The runner has Claude Code v2.1.334 or later, which the check requires:

```bash
claude gateway --config gateway.yaml --check config
```

The job starts no PostgreSQL service, because the check runs without a database. It does set every `${VAR}` that the file references and supplies every file named in a `${file:/path}` reference.

**The variable.** While listing those variables, the operator reconsiders the one inside the `managedMcpServers` entry. The gateway will expand it from its own environment at boot, ahead of the entry checks. What reaches each matching client is the literal value, which the client can read, so the operator treats it as visible to all developers under that policy.

**The smoke test.** Once the gateway serves the policy, the operator signs in on one client and runs `claude -p`. No security approval dialog appears, even though hooks need approval. A non-interactive run can't show the dialog, and the same holds for an Agent SDK session or a session in Claude Desktop's Code tab. The run used the pushed settings for itself alone and recorded no approval. When the operator next starts an interactive session, the dialog appears.